`templates/routines.md` is the template from which the `oncall-setup` skill in Anthropic's oncall-kit repository has Claude generate routine messages during Phase 4 (Install). Routines are the channel's scheduled, standing work. Claude fills in real channel names, cadences and bindings from `STACK.md`, the file mapping capabilities to tools. The order is fixed: handoff (read-only), morning sitrep (read-only, if chosen), alert investigation (posts diagnoses), and weather (opt-in, event-gated, if chosen in block 8 of the Interview phase).